**Least-privilege check: is read and write on S3 objects enough for the file store?** *Self-hosted Claude Managed Agents on Kubernetes. We may add GCP and Azure deployments later.*

Not quite. For the Files API, which is in preview on self-hosted servers, the server's workload identity needs more than get and put on the bucket. The required access by cloud is:

- **Amazon S3:** permission to get, put, delete, and list objects, plus permission to abort multipart uploads.
- **Google Cloud Storage:** the Storage Object User role.
- **Azure Blob Storage:** the Storage Blob Data Contributor role.

Add delete, list, and the multipart abort permission to your S3 policy. Grant this access to only one deployment per bucket.